Building a Claude computer use integration means producing a container for the desktop, code that executes each tool, and a loop that talks to the Claude API. Anthropic publishes a working version of each: the container in `Dockerfile`, the loop in `computer_use_demo/loop.py`, and the tool code under `computer_use_demo/tools`. A web interface for all three is included as well. The package is the computer use reference implementation, found at https://github.com/anthropics/claude-quickstarts/tree/main/computer-use-demo.